A freelancer who maintains websites for dental clinics wants to quote a flat fee for automated theme updates. A typical update is a 1-hour coding session on Claude Managed Agents with Claude Opus 5.6, `running` for the whole hour and consuming 50,000 input tokens and 15,000 output tokens with no prompt caching.

Claude Managed Agents bills tokens at the model's standard rates and adds session runtime:

| Line item | Calculation | Cost (USD) |
| --- | --- | --- |
| Input tokens | 50,000 × $4 / 1,000,000 | $0.20 |
| Output tokens | 15,000 × $20 / 1,000,000 | $0.30 |
| Session runtime | 1.0 hour × $0.08 | $0.08 |
| Total | | $0.58 |

Output is the largest item despite being the smaller token count. The $0.58 assumes standard rates: no web searches, no fast mode and no US-only inference pin. It doesn't hold on Amazon Bedrock, where AWS bills sessions.